A backend agent in Claude Managed Agents (beta) no longer needs a second model to review its design decisions, so its developer deletes the advisor lines from the configuration and sends an update. The advisor stays configured. On an agent whose type is already `multiagent_20261001`, anything an update doesn't mention retains its stored value, so silence changes nothing. Removal takes an explicit value in the update's `multiagent` block: `"advisor": {"type": "disabled"}`. The developer can skip resending `subagents` and `workflows`. Amazon Bedrock offers neither this type nor advisor models.